`/v1/organizations/analytics/usage` answers GET requests with the token and request counts of an organization on Claude Platform. Its companion, `/v1/organizations/analytics/cost`, answers with cost in USD. The pair make up the Usage and Cost Analytics API, which is in beta. Each endpoint reports the organization's history and can break it down by dimensions such as `model`, `workspace_id`, `api_key_id`, `service_tier`, `product` and `actor`. Both paths sit under `https://api.anthropic.com`.